A pub quiz hosting app on `claude-opus-5-6` has a test that asks simple trivia, alters the conversation on purpose, and expects a complaint. None comes, and the report of discarded reasoning is empty.

That report is the Claude API's `input_transformations` array, returned with the `thinking-binding-controls-2026-08-01` beta header. With `prefix_mismatch_behavior` set to `"drop_block"`, it lists thinking blocks that failed the prefix check because content before them changed. If the history contains no thinking block, nothing can be listed, so check for one first. Under adaptive thinking, `claude-opus-5-6` can skip thinking on an easy prompt.

Replace the trivia with a harder question, such as "How many positive integers below 500 have exactly 6 positive divisors?", and confirm in the Python SDK that the first response thought:

```python
assert any(block.type == "thinking" for block in response.content)
```

A clean run from a session without thinking blocks proves nothing.